**We manage our infrastructure with Terraform. Can the Claude Gateway example for Google Cloud be provisioned that way, and is there anything unusual about applying it?**

It can. The `examples/gateway/gcp` directory in the anthropics/claude-code GitHub repository includes a `terraform/` directory that provisions the full architecture for running Claude Gateway on Google Cloud. The detail to plan for is that it uses a two-pass apply, so provisioning takes two passes instead of one. The file `terraform/README.md` covers the two-pass apply, so read it before you start. Anthropic provides the Terraform files as part of a working example rather than a supported production deployment, to be adapted to your own environment.